`anthropic.claude-opus-5` is the Amazon Bedrock model ID for Claude Opus 5, a legacy Opus model from Anthropic. Its bedrock-runtime counterpart is `global.anthropic.claude-opus-5`. These two strings are the only exceptions to the model's usual name. The Claude API, Microsoft Foundry, Claude Platform on AWS, and both the Google managed and Anthropic managed versions of Claude Models on Google Cloud all take the unprefixed `claude-opus-5`.